At a game studio, the engine programmers need a few desktop Claude settings that differ from what the artists and writers get. Tomasz, the studio's administrator, had planned to keep a second copy of the whole configuration and hand it out to the programmers separately.

The studio configures Claude Desktop on third-party (3P) from the Enterprise Admin Console, so a permission policy covers this. A permission policy sets the settings that differ for one group of users. Tomasz edits the studio's configuration in the **Desktop 3P** section of **Organization settings** on claude.ai and puts the programmers' differing settings in a permission policy for their group. When a programmer signs in with a work account, the app downloads the settings that apply to that user.